**Q: Some records in our system have last-modified dates that are later than today. How does data-consolidate treat that?**

As a critical freshness finding. The data-consolidate skill in Claude for Manufacturing reasons that a created, last-modified or transaction date after the run time means either that system's clock is ahead or its data was seeded with future dates. Either way, none of its `as_of` values can be trusted. Claude reports the problem in the banner, per data source and with the latest such timestamp, gives no "data as of" or age for that system, and does not use its dates to set a window. The rows are kept and flagged `future_timestamp`. A due, promised or delivery date in the future is a commitment and does not trigger this finding.